A wedding-planning assistant on the Claude API has just run its venue-availability tool. Claude's response requesting that tool contained thinking blocks (types `thinking` or `redacted_thinking`) alongside the `tool_use` block. The developer's code rebuilds that response from its own edited copy, and the API answers with a 400 `invalid_request_error` whose message contains `` `thinking` or `redacted_thinking` blocks in the latest assistant message cannot be modified ``.

The correct way to continue has two steps:

1. Send the whole assistant message back unchanged, thinking blocks included.
2. Append the `tool_result`, the block carrying the venue dates, after that message.

This pattern fixes the error, since its cause is the application altering thinking blocks before returning them. The follow-up user message needs one `tool_result` for every `tool_use` block in the response, placed before any text.